Two connections to the same service in Claude can result from re-adding a connector without first removing the old one. When a provider moves its MCP server to a new endpoint URL, your original connection keeps running on the earlier address. Installing from the directory again creates a separate connection on the new address beside it. The directory offers the install again because, after an endpoint change, the Connectors Directory listing reads as not installed.